**Finance tutorials on Claude.com**

The finance tutorials on Claude.com are step-by-step guides that Anthropic lists as a resource in its guide to Claude for the financial industry. Their topics include financial analysis workflows, using PitchBook and FactSet for research, installing the financial services plugins, and Excel-based modeling. Anthropic notes that the tutorials cover more than these four subjects.